"We have money in the account," insists a customer of a meeting-minutes service, attaching a screenshot of a positive balance. The service's developer keeps receiving `402 linked_organization_spend_limit_reached` for that customer and suspects a bug.

Both observations can be true. The service uses linked billing, which is in beta under Claude Platform OAuth and charges Claude API requests to a customer's linked Claude organization. Some credits can't pay for these requests, so a balance above $0 USD can still produce this error.

Timing is another explanation. A person with the Admin or Billing role at the customer can buy credits on the Billing page in the Claude Console, but a purchase can take some time to apply. A request sent soon afterward may get the same `402`, and the developer should try again later. The app's spend cap and the organization's monthly spend limit also return this code.